**I'm new to this. I assumed the Zoom plugin's Video SDK triage checklist only covers web apps, since that's what I build. Is that so?**

No, web is one of seven platforms that it asks about. The first step of the Video SDK triage intake, a reference in the Zoom plugin for Claude, is to find out which platform is in use: `web`, `react-native`, `flutter`, `ios`, `android`, `windows` or `linux`.

That same step asks about the UI approach, which has two options. An app either uses the UI Toolkit, the package `@zoom/videosdk-zoom-ui-toolkit`, or it has a custom UI built on direct SDK APIs. As a web developer, you would answer `web` and then say which of those two approaches your app takes.